**Why the first call shows no gain**

Leila, an engineer at a tutoring startup, tests a way to make repeated Claude API calls quicker. She sends one request containing a long physics syllabus, sees nothing being reused, and wonders whether the test failed.

She is using prompt caching, and one request cannot show reuse. In prompt caching, the initial request writes to the cache and follow-up requests read from it. On that first call, Claude still performs all its usual preprocessing (tokenizing the prompt, creating embeddings and adding context) and stores the results.

To see the effect, Leila sends a second request containing the same syllabus while the cached content is still alive, which by default means within 5 minutes. That follow-up reads from the cache, executes more quickly and costs less for the cached portion.